**SEP-2149: open meetings and advance notice for MCP groups**

SEP-2149, the Model Context Protocol (MCP) governance proposal created 2025-01-15 and now Final, sets access and notice rules for all meetings of Working Groups and Interest Groups. Every meeting must be open to all community participants, which rules out closed meetings and organization-internal ones. Each meeting must also be published on meet.modelcontextprotocol.io at least 7 days in advance. Both requirements apply whatever format or frequency a group chooses. As a Final SEP, it preserves the accepted design and does not track changes made afterward.